**Which default governs featured connectors in Claude Science**

In the standalone Claude Science desktop app, a featured connector that has not been set individually follows the organization-wide default, or the plan default when the organization has none. The Claude API's compliance feed, `GET /v1/compliance/activities`, logs changes to that organization-wide default in the `updates` of a `ClaudeOrganizationSettingsUpdated` activity. A null `previous_value` shows that the plan default applied beforehand, and a null `current_value` shows the default being removed; a boolean says whether such connectors are on for members. The update's `type` is `claude_science_featured_connectors_default_changed`.